For work on organizations and the technologies they use, a company research plugin in the Claude marketplace offers one tool with a technology name and three with organization names. The technology tool is `SearchTechnologies`. The organization tools are `FindOrganizations`, `EnrichOrganization` and `MatchOrganizations`. All four belong to Sumble, whose listing gives its tools by name only, without a description of each.